# Worked example: Claude Tag after a project channel is shared with a supplier

A team has been using Claude Tag, Claude's Slack app, in `#launch-plan`. They then share the channel with a supplier through Slack Connect, the Slack feature for channels shared with another company. An admin has set **How should Claude work in channels with guests** to **Channel only**, so Claude is allowed to answer there. Three things happen during the first day.

**Morning: an old thread.** Priya returns to a thread where Claude was drafting a schedule last week and mentions `@Claude`. Claude doesn't pick the work up again. It posts:

```text
This channel is now shared with another organization through Slack Connect, so this thread's earlier session can't continue here,
```

Threads that Claude was already working in before the channel was shared can't continue. Priya starts a new thread, mentions `@Claude` there, and gets an answer.

**Midday: a workflow post.** A Slack workflow posts a shipment update that ends with `@Claude`. Nothing comes back, because in a Slack Connect channel Claude doesn't reply to messages posted by other apps, bots, or workflows, mention or not. The update does reach Claude as context. When Marco replies to it with "`@Claude` which items are late?", Claude answers him.

**Afternoon: the supplier's Claude.** The supplier also uses Claude, and its Claude posts a summary in the channel. The team's Claude doesn't reply to it. Marco wonders whether his admin could silence the supplier's Claude, but that isn't possible from his side: when both companies use Claude, each company's settings decide only whether its own Claude answers.